A screening note such as "two-year gap 2022-2024, and the resume has several typos" can shift a candidate's ranking even though neither item appears in the scoring rubric. The owner has no way to spot the shift, since the final number looks identical whether or not those items counted. Anthropic's hiring-screener skill, found in the small-business plugin, calls all such factors noise and says several of them are unlawful. For those reasons it tells Claude to leave anything the rubric does not name out of a candidate's score.